`tool_removal` withdraws a tool partway through a Claude API conversation without editing what was already sent. The tool's entry stays in the `tools` array. That detail is required on models with preserved thinking, such as Claude Mythos 5.1 and Sonnet 5.5+, because each `thinking` block's `signature` records the set of `tools`, and a changed set invalidates the block. The counterpart for adding a tool is `tool_addition`. Changing the tool set directly is a Tier 2 (fixable) break, and this pair is its append-only form.